**Test plan: assertions for fallback credit handling in Python**

Fallback credit (Claude Platform beta, `fallback-credit-2026-07-01`) rebills cached tokens as cache reads when a refused request is retried on another model, the fallback model, with the refusal's credit token. The Python helpers below work on `usage` dictionaries stored as fixtures: one for a retry without credit, one for the same retry with it.

```python
def check_shift(plain, credited, cap):
    moved = (plain["cache_creation_input_tokens"]
             - credited["cache_creation_input_tokens"])
    gained = (credited["cache_read_input_tokens"]
              - plain["cache_read_input_tokens"])
    assert moved == gained
    assert 0 <= moved <= cap

def failure_reason(usage):
    credit = usage.get("fallback_credit") or {}
    return (credit.get("status") or {}).get("reason")
```

**Case 1: equal movement.** Whatever leaves `cache_creation_input_tokens` must appear in `cache_read_input_tokens`. Don't assert that caching was skipped. The cache is still written, and the next turn on the fallback model can read it.

**Case 2: the ceiling.** `cap` stands for what the refused request read from its cache, which the credit never exceeds. Avoid asserting that `moved` equals `cap`, because the amount is measured on the prompt as the fallback model counts it.

**Case 3: zero is valid.** A redeemed token may move nothing, for example when the prompt is already in the fallback model's cache. The lower bound in `check_shift` is inclusive for that reason.

**Case 4: silent full price.** A best-effort retry succeeds at the normal price if its token fails. Assert that `failure_reason`, which reads `usage.fallback_credit.status.reason`, reaches the logs, and that no pending credit is booked, since such a retry is never credited afterward.

**Case 5: rejection.** When the API rejects the retry, the cost recorded should be zero, as rejected retries aren't billed.